The destination of a webhook endpoint's deliveries is an HTTPS URL, and the Anthropic Terraform provider treats that address as a Sensitive String. Anyone who needs to know where deliveries for a listed endpoint go will find the address in the read-only `url` attribute. Every item returned by the `anthropic_beta_organization_webhooks` data source has this attribute in its nested schema.